**Strict tool use in the Messages API**

Strict tool use is a Messages API feature, turned on with the flag `strict: true` in a tool definition, that makes the input Claude writes for a tool call match the tool's `input_schema`. Without the flag, Claude usually follows the schema, but nothing enforces it. A call can then arrive with the string `"2"` where the integer `2` belongs, or with a required field missing, and the backend rejects it. As of October 2026, a strict call can still miss the schema after a refusal, a cutoff at `max_tokens`, or a capitalization change in an `enum` or `const` string.

```json
"strict": true
```